**`InternalServerException`, `InternalServerError` and `is_server_error()`**

`InternalServerException` in the Java and PHP SDKs covers the whole 5xx range of Claude API responses, including 500, 504 and 529. Ruby's name for it is `InternalServerError`. Rust expresses the range as a guarded pattern, `CallError::Api(error) if error.is_server_error()`. Because 504 and 529 fall inside the range, any handler meant only for one of them has to be listed earlier.

```php
try {
    // Claude API call
} catch (GatewayTimeoutException $e) {
    // 504
} catch (OverloadedException $e) {
    // 529
} catch (InternalServerException $e) {
    // remaining 5xx
}
```